**Who has to write the `while True`?**

After building an inventory agent step by step on the Claude API, a developer owns a loop with several duties: issue each request, return every response intact so that its thinking blocks survive, and answer each `tool_use` block with a `tool_result`. Writing it once shows where thinking appears and what must be sent back. Maintaining it by hand is optional, though, since Claude Platform offers something that runs this loop for you, called the tool runner.